An IT administrator is preparing a package list for company laptops, some x86_64 and some arm64. Staff will give Claude long-running tasks on these machines, and she wants the dependencies written down per architecture.

The feature involved is Cowork, the part of the Claude desktop app for longer agentic work. On Linux, where the app is in beta, Cowork runs tasks in a virtual machine hosted with QEMU and KVM, so it needs QEMU and UEFI firmware packages:

- On x86_64: `qemu-system-x86`, `ovmf`, and `virtiofsd`
- On arm64: `qemu-system-arm`, `qemu-efi-aarch64`, and `virtiofsd`

One exception affects her older laptops. Ubuntu 22.04 has no `virtiofsd` package, so the Claude desktop app uses a bundled copy on that release, and she leaves it off the list there. A plain `apt install claude-desktop` pulls these packages in by default as recommended packages.